**Q: I'm planning a long-lived product. How long will the current Claude models stay available, and does that hold on Bedrock too?**

On platforms Anthropic operates, it commits to retiring these models no sooner than:

- Claude Haiku 5.5: October 7, 2027
- Claude Fable 5.2: November 9, 2027
- Claude Opus 5.6 and Claude Sonnet 5.6: December 21, 2027

Each is an earliest possible date rather than a scheduled shutdown. The commitment doesn't carry over to Amazon Bedrock, because partner-operated platforms set their own dates. Bedrock has its own lifecycle dates, and so does Claude Models on Google Cloud (Google managed). If you deploy through either of those, plan around the partner's schedule instead of the dates above.